On a whiteboard at an internet provider, the design for a router-troubleshooting chat shows five boxes: three agents that each answer the customer's question, one that tallies their votes, and one that audits the winner.

Claude Managed Agents (beta) can run several agents in one session, but this is the wrong job for it. A roster of subagents, or a dynamic workflow run, suits work that splits into independent pieces. The whiteboard's boxes all redo or grade one and the same answer. An agent that takes questions or problems one at a time, such as document Q&A, a tutoring solver or a support agent, should work out each answer itself, with no extra solvers, checkers, voters or auditors. Each extra pass multiplies the cost of every answer.

The design shrinks to one agent. Should a checker be explicitly requested, the developer builds it and states what it adds to each answer's cost.